**After finding a vulnerability in Claude Code**

Someone who discovers a security flaw in Claude Code should keep it out of public view and send it to Anthropic. The write-up needs to explain in detail how to reproduce the problem. Public disclosure should wait until Anthropic has been given time to address what was found. The place to file the report is the HackerOne program that Anthropic uses for such vulnerabilities.